# Briefing: what Zoom Client View manages and what the app controls

The Zoom Meeting SDK Web Client View takes over the full page with the standard Zoom interface, and apps talk to it through the `ZoomMtg` global singleton. This briefing summarizes how the `zoom-meeting-sdk-web-client-view` skill, in the partner-built Zoom plugin for Claude, divides responsibility between the SDK and the host app.

**Elements that the SDK inserts.** Two DOM elements arrive automatically. `#zmmtg-root` is the main meeting container, and `#aria-notify-area` is used for accessibility announcements. Application code should neither create nor remove them manually.

**Styling that the app can add.** When a React or Next layout covers the meeting, the skill offers CSS that pins the container to the viewport and lifts it above other fixed elements:

```css
#zmmtg-root {
  position: fixed !important;
  inset: 0 !important;
  z-index: 9999 !important;
}
```

**Limits on calls.** Four methods carry rate limits, which the skill expresses in seconds:

| Method | Limit |
|---|---|
| `mute()` | 1 second |
| `muteAll()` | 5 seconds |
| `join()` | 10 seconds |
| `callOut()` | 10 seconds |

**The view that the app picks.** Unless SharedArrayBuffer and gallery-view prerequisites have been fully set up, the recommended option when calling `ZoomMtg.init()` is `defaultView: 'speaker'`.

**The language that the app picks.** The `ZoomMtg.i18n` object handles translations. `ZoomMtg.i18n.load('de-DE')` loads a language, here `de-DE`, while `ZoomMtg.i18n.reload('de-DE')` reloads it. To inspect the state, `ZoomMtg.i18n.getCurrentLang()` gets the language in use and `ZoomMtg.i18n.getAll()` gets the whole set of translations.